A custom coding agent, a bash and text editor harness, or a computer use loop might show fewer tool calls per response after moving from an earlier model to a newer one. In long agent loops like these, where upcoming reads are implied rather than stated, this is a known tendency of Claude Fable 5.1. An instruction to batch independent tool calls is the remedy. Applications that use standard function calling on Claude Fable 5.1 are not affected.